**Q: I keep seeing snippets of individual hooks or settings for Claude Code, but is there anywhere that shows how someone fits all the pieces together? And should I treat those examples as best practice?**

The `claude-code/workflows/` directory in the GitHub repository anthropics/claude-code-playground covers this. It holds end-to-end personal Claude Code setups. Each one shows how a single person, or a single workflow, combines `CLAUDE.md`, settings, hooks, skills, subagents and habits to get real work done.

They are not best-practice guides, though. As with the other Claude Code setups in that repository, the entries in `workflows/` are personal setups shared as-is, not recommendations. They record how someone actually configures the tool. For examples of one kind of setup at a time, the repository has sibling directories such as `hooks/`, `claude-md/` and `settings/`.